Eight tool names in one Claude marketplace plugin each point to a particular platform. In alphabetical order they are:

- `amazon_ads`
- `chatgpt_ads`
- `google_ads`
- `google_analytics`
- `klaviyo`
- `linkedin_ads`
- `meta_ads`
- `tiktok_ads`

They appear in the tool list published for the Adspirer Ads & Performance Marketing Agent, whose listing describes it as an agent for ad management, optimization and reporting.